Helping people take action on home projects from inside Claude is the stated purpose of one integration in the Claude marketplace. Its tagline reads "Find and hire local pros in Claude", where "pros" refers to home service professionals in the user's area. That marketplace plugin is Thumbtack, which brings the Thumbtack service into Claude.